API Checks, Browser Checks, URL Monitors, ICMP Monitors, Playwright Check Suites and Heartbeat Monitors are kinds of monitoring checks that the Checkly plugin's listing on the Claude marketplace gives as occasions for using one particular skill. When a task involves any of them, the skill intended for it is `checkly`, which works on monitoring checks using the Checkly CLI (command-line interface).